The cache diagnostics feature for Claude's prompt caching has the API compare consecutive requests and report the point where the prompt prefix diverged. It automatically handles many steps on the manual troubleshooting list, a list that includes confirming that cached sections are identical across calls and that the breakpoint sits on a block that doesn't change. Use it when caching produces unexpected behavior.